**Markdown resource files in `ant apply`: agent versus deployment**

Markdown with frontmatter is a format that `ant apply` (Anthropic CLI, 2.18.0 or later) accepts for two kinds of Managed Agents resource, and it reads the parts differently for each.

- `agents/summarizer.md`: the YAML frontmatter is the agent config, and the Markdown body is the system prompt.
- `deployments/nightly.md`: the frontmatter is the deployment create body, and the Markdown body is the message that starts each run.

Text below the frontmatter is therefore a system prompt only in the agent file.